A property listings site in PHP lets Claude search neighbourhood guides, which come back long. The developer wants those results cached for later API calls and needs working loop code.

The beta tool runner in the Claude PHP SDK executes tools automatically but offers no callback to edit its results, so prompt caching requires building each `tool_result` by hand. Below, `$runner` comes from `$client->beta->messages->toolRunner(...)` and `$searchDocuments` is the tool given to it.

```php
foreach ($runner as $message) {
    $toolResults = [];
    foreach ($message->content as $block) {
        if ($block instanceof \Anthropic\Beta\Messages\BetaToolUseBlock) {
            $toolResults[] = [
                'type' => 'tool_result',
                'tool_use_id' => $block->id,
                'content' => $searchDocuments->run($block->input),
                'cache_control' => ['type' => 'ephemeral'],
            ];
        }
    }

    if ($toolResults !== []) {
        $runner->pushMessages(
            ['role' => 'assistant', 'content' => $message->content],
            ['role' => 'user', 'content' => $toolResults],
        );
    }
}
```

Pushing both messages replaces the runner's own append for that turn.